Three things differ in models after Claude 5.0, according to the deployment guide of anthropics/commerce-agents. Their thinking is signed over the conversation preceding it. A forced `tool_choice` gets refused. Text that the model writes next to a tool call comes back as a hidden thinking block. The repository's shopping and merchant agents run a different turn loop for these models than for earlier ones, and the config value that chooses the loop is `append_only_history`, which is true for them.